**Q: Enterprise Search plugin: which command runs a query, and can I narrow it down?**

Use `/search`. In the Enterprise Search plugin from the Claude marketplace, that command queries across all of your connected sources at once, which can include chat, email, cloud storage, wikis, project management, CRM and ticketing. It also supports filters, and the plugin's listing gives these four as examples:

```
from:
in:
after:
type:
```

The plugin's other command, `/digest`, does a different job: it generates daily or weekly activity summaries grouped by topic.